The system prompt of a local session, a session on a user's machine, is not disclosed by Anthropic's Compliance API. The transcript contains a marker message that stands in for it. Local session transcripts have a second omission at the block level: their `text` blocks come without citation metadata. An integration should plan on having neither the system prompt nor the citations for these sessions.